**Q: Our counterparty's NDA never says we can keep copies after the return-or-destroy obligation kicks in. Does triage-nda treat that as a RED, do-not-sign problem?**

No. In the `triage-nda` skill of Anthropic's legal plugin (knowledge-work-plugins repository), a return/destruction clause lacking an explicit retention exception triggers YELLOW (counsel review needed), provided the NDA is not fundamentally problematic. The skill notes that the exception is likely implied but should be added. Several other YELLOW triggers are of similar weight: governing law in an acceptable but non-preferred jurisdiction; minor asymmetry in a mutual NDA, such as one party having slightly broader permitted disclosures; marking requirements that are present but workable; and unusual but non-harmful provisions, such as an obligation to notify of a potential breach.